**Q: Era Context plugin for Claude: the tools for automation rules and tags are filed under transactions, right?**

Yes. In Era Context, the personal finance plugin in the Claude marketplace, both carry the `transactions` name prefix: `transactions__manage_automation_rules` and `transactions__manage_transaction_tags`. They are two of the plugin's five transaction tools. The other three have names built on "list" instead of "manage": `transactions__list_transactions`, `transactions__list_recurring_charges` and `transactions__list_spending_categories`. Spending categories therefore appear in the transactions group as well, while tools such as `insights__analyze_spending` fall under the separate `insights` prefix.